The `<intents>` block in a Claude ticket routing prompt spells out every valid intent, meaning each category label a ticket may receive. An instruction after the block limits each request to one intent, the most applicable. An example with three categories:

```text
<intents>
<intent>Support, Feedback, Complaint</intent>
<intent>Order Tracking</intent>
<intent>Refund/Exchange</intent>
</intents>

A request may have ONLY ONE applicable intent. Only include the intent that is most applicable to the request.
```